**Troubleshooting: HTTP 403 from Get Bundle Domain (Claude Tag, beta)**

*Symptom.* A request to the Claude API's beta Claude Tag organization endpoint for reading one Bundle Domain (a Bundle's network rule) comes back with status 403.

*Why the status is not enough.* Get Bundle Domain lists four error codes of its own, and every one of them uses HTTP status 403:

- `api_key_scope_missing`
- `claude_tag_writes_not_enabled`
- `compliance_configuration_restricted`
- `organization_level_scoped_api_key_required`

The status line alone cannot tell you which of the four occurred.

*Find the specific code.* It is in the response body, as the value of `error.details.error_code`. Repeat the call and extract that field, for example with `jq`:

```bash
curl -s https://api.anthropic.com/v1/organizations/claude_tag/bundles/$BUNDLE_ID/domains/$DOMAIN_ID \
    -H 'anthropic-version: 2026-10-21' \
    -H 'anthropic-beta: experimental-claude-tag-2026-10-21' \
    -H "Authorization: Bearer $ANTHROPIC_API_KEY" \
  | jq -r '.error.details.error_code'
```

*Confirm which key was sent.* Two of the codes, `api_key_scope_missing` and `organization_level_scoped_api_key_required`, mention the API key in their names. The request above passes the key as a bearer token, in the header `Authorization: Bearer $ANTHROPIC_API_KEY`, so check that the variable holds the key you meant to use.

*If the failure matches none of the four.* The list is not the complete set of possible failures. Like any method, Get Bundle Domain can also return the Claude API's general HTTP errors, so read the whole response body when none of the four codes appears.